A software company's counsel is reviewing a customer-facing AI feature. The product manager says the home country's rules are all that matter, since the headquarters is there, although customers live in several other places.

The use-case-triage skill in Anthropic's claude-for-legal ai-governance-legal plugin looks at where the affected people are. It tells Claude to ask: "Who's affected, and where are they? (Employees / customers / the general public / specific groups.) Which jurisdictions? (Not just where your company is — where the affected people are.)"

Claude then checks the use case against every regime listed under `## Regulatory footprint` in the practice profile, `~/.claude/plugins/config/claude-for-legal/ai-governance-legal/CLAUDE.md`, not just the primary one, and flags conflicts. The skill explains that AI rules vary materially by jurisdiction, so an APPROVED classification in one footprint may be CONDITIONAL or prohibited in another.